**Pattern matching in the Anthropic Ruby SDK**

Pattern matching is the house idiom in two directories of the Anthropic Ruby SDK, `lib/` and `test/`. Sorbet, one of the type checkers in the project's lint step, doesn't read either of them. The typed examples follow a different convention and use `case … when`. The anthropic-sdk-ruby repository's CLAUDE.md contributor guide records this split in its style notes.